A retail-forecasting platform offers Enterprise Frontier Safeguards (EFS) to store chains, several of which hold their own encryption key or storage bucket. An email from Anthropic reports that one chain's key was disabled. The on-call developer archives it, assuming the chain's administrators got the same message.

They probably didn't. When a key is revoked or disabled, or a bucket fails its daily check, Anthropic usually emails the platform's organization and not the customer. The platform has to tell the customer who holds that key or bucket, so that the customer can fix the failure in their cloud account.

The team changes its runbook. Each such email now opens a ticket, and whoever is on call identifies the chain that holds the key or bucket and contacts it about the failure.